**Only zero counts as a pass in a thinking-history build step**

A build step that guards a Claude Fable 5.1 application against history edits, which invalidate replayed thinking blocks, should pass on zero alone. An inconclusive conversation yields 1 from the replay probe and a broken conversation yields 2, and the higher number does not rank as more severe. The request diff signals a mismatch or a chain break with 1. Treating every non-zero status as the signal covers both Python scripts: the probe `drop_block_probe.py`, which calls the Claude API, and the diff `prefix_diff.py`.